**Design note: splitting a research agent into a lead and a low-cost reader**

Our research agent runs on Claude Managed Agents (beta) with `claude-opus-5-6` as coordinator, the agent that plans and delegates. This note records why we added a second agent to its roster, the list of agents it may delegate to.

The delegated tasks are mainly search, reading and extraction. They are heavy on input tokens and light on difficult reasoning, so the large model is better spent on plans, checks and the final synthesis while a small model reads in bulk.

For the reader we chose Claude Haiku 5.5. Claude Sonnet 5.6 is the alternative should the tasks come to demand more judgment from the worker. The reader is its own agent, on a smaller current-generation model, with a tightly scoped prompt and a tool list trimmed to what it uses. In the Python SDK:

```python
worker = client.beta.agents.create(
    name="Web researcher",
    description="Low-cost, read-only researcher for one well-scoped question.",
    model="claude-haiku-5-5",
    system="Answer exactly the question you are given. Report concise findings with a source URL or file path for every claim.",
    tools=[{
        "type": "agent_toolset_20260401",
        "default_config": {"enabled": False, "permission_policy": {"type": "auto"}},
        "configs": [{"name": n, "enabled": True} for n in ("read", "glob", "grep", "web_fetch", "web_search")],
    }],
)
```

The lead's `multiagent` block lists the worker alongside the self entry, and also offers it to workflow runs:

```python
multiagent={"type": "multiagent_20261001",
            "subagents": {"type": "enabled", "predefined_agents": [worker.id, {"type": "self"}],
                          "inline_agents": {"type": "disabled"}},
            "workflows": {"type": "enabled", "predefined_agents": [worker.id],
                          "inline_agents": {"type": "disabled"}}}
```

We kept `{"type": "self"}` so the lead can still spawn a copy for a sub-analysis that needs its full capability.